**Anthropic Terraform CLA: "control" means owning more than half the shares?**

Not quite. The share threshold in the Anthropic Terraform project's Individual Contributor License Agreement (CLA) v2.2 is fifty percent (50%) or more of the outstanding shares, so exactly half qualifies. Share ownership is also only one of three alternative tests. Control can equally mean the power, direct or indirect, to cause the direction or management of the entity, whether by contract or otherwise, or it can mean beneficial ownership of the entity. The definition matters because the agreement uses control to decide which related legal entities count as a single Contributor.